**Q: Does the financial table on a `/one-pager` slide show just one year of numbers? And what sits beside it?**

It shows two. In the layout template of the `/one-pager` command, from the Investment Banking plugin in Anthropic's anthropics/financial-services repository, the Key Financials table has two fiscal-year columns, labeled FY24 and FY25E, and the second is an estimate. Its rows are revenue, EBITDA, margin and EV/EBITDA, the ratio of enterprise value to EBITDA.

Next to the table, the Stock Performance / Ownership quadrant shows a one-year stock chart and a list of top shareholders with percentages. The template illustrates that list with Vanguard, BlackRock and State Street, each followed by a placeholder "X.X%".